On Claude Haiku 4.5, a request with one or more tools carries 496 extra tokens under `auto` or `none` and 588 under `any` or `tool`. Other models have their own figures, and wherever both are listed, the `any`/`tool` figure is higher. Choosing `none` while still supplying tools keeps the overhead; it drops to 0 for `none` when `tools` is left out. The setting in question is `tool_choice`, and the overhead is the Claude API's automatic tool use system prompt.